A cluster administrator is deciding who may create objects in the namespace where agent sessions run, and he asks how an existing object gets recognized as a session's own.

`cma-dispatcher` (anthropics/anthropic-cli), which provisions one sandbox pod per CMA session, answers that with labels. Each session handle, a SandboxClaim on the claim path or a Sandbox on the direct path, is created with `anthropic.com/session-id` and `app.kubernetes.io/managed-by: cma-dispatcher`. It gets no lifetime that would delete the session's volume. An existing handle is reused only when it carries both labels for that session, and a suspended Sandbox is set back to running.

The administrator should weigh one limit when granting write access: whoever can create claims in the namespace can also label them, so the labels are only as trustworthy as the namespace's writers.